Noor's prompt for a nonprofit's daily status report has grown to several screens. Rules about sections, tone, summarizing and blockers are tangled together with that day's activity log in one Python string sent to the Claude API.

A Skill separates the stable part from the changing part. Noor moves the rules into a `SKILL.md` file, the instruction file at the core of every Skill, and uploads its folder ahead of time. The activity log remains a plain string passed in at request time, and the user prompt shrinks to one line:

```python
messages=[
    {
        "role": "user",
        "content": f"Generate the daily status report from this activity log:\n\n{activity_log}",
    }
]
```

She calls `client.messages.create` in the Anthropic Python SDK with `claude-opus-5`, the Skill in `container.skills` and the required code execution tool enabled. The report's sections, tone and blocker handling come from the Skill.